An insurance firm's internal claims tool is written in Angular, and Dede has been assigned to add Zoom's ready-made video call screens so adjusters can talk with field staff. She has the package installed and wonders where the stylesheet belongs in an Angular project.

For the Zoom Video SDK UI Toolkit, the pre-built video chat interface powered by Zoom Video SDK, Angular has its own step. The Zoom plugin's reference in Anthropic's knowledge-work-plugins repository says to add the toolkit's CSS to `angular.json`, as an entry in the `"styles"` array:

```json
"styles": [
  "node_modules/@zoom/videosdk-ui-toolkit/dist/videosdk-zoom-ui-toolkit.css"
]
```

The entry is a path into `node_modules`, and the reference spells it `node_modules/@zoom/videosdk-ui-toolkit/dist/videosdk-zoom-ui-toolkit.css`. Dede opens `angular.json`, finds the `"styles"` array and adds that line to it.